**Q: How can I tell where a statute cited in a commercial-legal SaaS review came from, and may those bracketed labels be tidied away?**

The saas-msa-review skill in anthropics/claude-for-legal requires a tag on any cited statute, regulation or case:

- `[Westlaw]`, `[statute / regulator site]` or the MCP tool name, for citations retrieved from a legal research connector
- `[web search — verify]`, for web-search citations
- `[model knowledge — verify]`, for citations recalled from training data
- `[user provided]`, for citations from the counterparty draft or house files

Anything tagged `verify` carries higher fabrication risk and should be checked first. On tidying, the skill's instruction is explicit: "Never strip or collapse the tags."